An event-venue manager's assistant checks room availability across several dates. Its developer wants one loop body that works whether a reply asks for a single lookup or for many at once.

The Claude API pattern for parallel tool calls, meaning several `tool_use` blocks in one response, collects results in a list and sends them as one user message. In the Anthropic Python SDK, continuing from a first `response`:

```python
while response.stop_reason == "tool_use":
    tool_results = []
    for block in response.content:
        if block.type == "tool_use":
            result = run_tool(block.name, block.input)
            tool_results.append({
                "type": "tool_result",
                "tool_use_id": block.id,
                "content": json.dumps(result),
            })
    messages.append({"role": "assistant", "content": response.content})
    messages.append({"role": "user", "content": tool_results})
    response = client.messages.create(
        model="claude-opus-5-6",
        max_tokens=1024,
        tools=tools,
        messages=messages,
    )
```

`run_tool` is the developer's function that executes a tool by name. The list is reset on each pass, and both appends happen after the inner `for` loop finishes.